The front desk of a hotel has one computer and one computer login, used by three receptionists across shifts. The manager can't split the login, and the night receptionist keeps finding Claude Desktop still signed in as the afternoon person.

The hotel group deploys Claude Desktop with the Enterprise Admin Console, which provisions each user a Claude account to sign in and receive settings. When people must share a computer login, each person should choose **Log out** from the account menu when finished, so that the next person signs in with their own Claude account. This habit has a limit. Claude Desktop keeps conversation history for each computer login and organization, and **Log out** doesn't delete it, so the receptionists still see each other's conversations. The recommended setup remains a separate computer login for each user.